IT leaders who accelerate vulnerability discovery should also plan for more validation and remediation capacity, according to advice Anthropic published on November 30, 2026 alongside the release of Claude Mythos 5.2 in AWS GovCloud (US). A larger volume of findings brings more work for the people who must verify them and approve fixes. Anthropic summed up the constraint in one sentence: “Validation is the new bottleneck.”